`secretKeyRef.name`, read from the `TUNNEL_TOKEN` entry of each gateway pod, gives the connect token Secret in use on a Helm install of a Claude Enterprise MCP tunnel. Run the query once no old pod remains and every new pod is Ready, meaning connected to Anthropic:

```bash
kubectl -n mcp-tunnel get pods -l app.kubernetes.io/instance=mcp-tunnel,app.kubernetes.io/component=gateway \
  -o jsonpath='{..env[?(@.name=="TUNNEL_TOKEN")].valueFrom.secretKeyRef.name}'
```

Don't delete the old Secret if the new name is missing or any other name shows up. For an install with another name, replace `mcp-tunnel` with it.